**Q: How do I make the workflow runs of my Claude Managed Agents coordinator use my reviewer agent? It's already in `subagents`.**

Configure the `workflows` member too. Dynamic workflows, the runs a coordinator starts for work with many pieces, have their own `predefined_agents` and `inline_agents` settings inside the `multiagent_20261001` block (beta). In Python, with `reviewer` as your stored agent:

```python
"workflows": {
    "type": "enabled",
    "predefined_agents": [reviewer.id],
    "inline_agents": {"type": "disabled"},
},
```

With this in place, runs use the reviewer. Inline agents are ones the coordinator defines for itself, and they run on its model with all of its tools. If your workers were chosen for lower cost or a narrow tool set, disable inline agents under both `subagents` and `workflows`, and list the workers in each.